Federally regulated practices require their own sector-specific notice, and a website privacy policy does not substitute for it. For that reason, checking the website policy alone is not enough for a team subject to a sectoral regime. The team's regimes are recorded under `## Regulatory footprint` in a plugin config, and for each sectoral regime listed there, current practice is also diffed against the matching notice, or the absence of a configured notice is reported. This rule belongs to the sweep mode of policy-monitor, a skill in the privacy-legal plugin of Anthropic's claude-for-legal repository on GitHub.